**Giving Claude a brand folder on a single computer**

Someone who has colors, type, logos and rules in a folder can have Claude follow them in designs and decks without an admin publishing anything. In Claude Desktop on third-party (3P), this is called adding a design system on one computer. The folder needs `README.md` at the top level, and its name matters because it becomes the title. The path is **Settings > Design systems**, then **New design system**, then **From a folder**, followed by picking the folder and confirming. Before Claude Desktop 20.10192.0, clicking **New design system** opens the folder picker directly. The feature needs version 5.11492.0 or later.